**Choosing the CA setting for an HTTPS MCP server behind a tunnel**

Who issued the certificate decides how a Claude Enterprise MCP tunnel proxy is configured for an `https://` route. A public certificate authority (CA), or one you built into the proxy's image, calls for setting `upstream.tls.include_system_cas` to `true`. A private CA that isn't in the image goes into a bundle mounted in the proxy's container, alongside whatever CAs the bundle already contains, since all routes share these settings. The setting that names this bundle is `upstream.tls.ca_file`.